Claude Platform on AWS has a dedicated procedure for setting up a customer-managed key (CMEK), titled "Set up CMEK on Claude Platform on AWS". A CMEK is the key you hold for Anthropic to encrypt your data with. Claude Models on Google Cloud (Anthropic managed) has a separate path: open the Claude Console from the Google Cloud console, then follow the steps for your own key in "Add cloud resources". That path requires `roles/claude.admin` instead of Organization Admin, and it doesn't require a bucket.